**`PermissionRequest` hook decisions in Claude Code**

`PermissionRequest` is a Claude Code hook event whose handler can answer a permission request in the user's place. The handler returns JSON containing `hookSpecificOutput`, and the key field there, `decision.behavior`, either allows or denies the request. An allowing response has two further options: it can modify the input of the tool in question, and it can apply permission rules so that the user is not prompted again.